A credit officer is reviewing a loan request from a furniture wholesaler. He needs to see how heavily the company already borrows, and how quickly it moves stock and collects from customers.

The analyzing-financial-statements skill in Anthropic's claude-cookbooks repository has a category for each need, with three measures in each. For borrowing, the leverage ratios are debt-to-equity, interest coverage and debt service coverage. For how hard the company's resources work, the efficiency ratios are asset turnover, inventory turnover and receivables turnover. The officer provides the wholesaler's income statement, balance sheet and cash flow data, then names those six ratios in place of asking for "all". The skill requires accurate financial data, so the results are only as sound as the statements he supplies.